Download Code Artifact Content, an endpoint of Anthropic's Compliance API, streams an Artifact's current content as the response body. An Artifact is a page or site from a Claude product such as Claude Code, or a document made from a built-in type such as Slides. The body is delivered in chunks and has no `Content-Length` header. Only the Artifact's ID appears in the path:

```
GET /v1/compliance/apps/code/artifacts/{artifact_id}/content
```